To be drillable and checkable, a study card needs its content and its schedule in one place. One format puts seven fields under a `### Card [N]` heading: Q for a single concept, A for the rule in one or two sentences, Source for the outline section, casebook page or class note date, Bucket beginning at `new`, Last reviewed, Next review set to today's date, and optional Notes for distinctions, exceptions and traps. This markdown layout is the one used by the flashcards skill in the law-student plugin of anthropics/claude-for-legal.